**Is the NuGet `Anthropic` package still the tryAGI community library?**

*I've used the `Anthropic` package on NuGet for ages and always understood it to be tryAGI's community project. A colleague insists it's official. Who's right, and what happens to my old code?*

Your colleague is right about current versions. As of version 10+, the NuGet package named `Anthropic` is the official Anthropic SDK for C#. What you remember applies to versions 3.X and below, which carried the community-built tryAGI SDK under that same name.

The tryAGI library has since moved to a different package, `tryAGI.Anthropic`. If your project needs to keep using that former client, change its package reference from `Anthropic` to `tryAGI.Anthropic`. Taking version 10 or later of `Anthropic` gets you the official SDK for the Claude API instead.